Incident responders at a payroll-software vendor want Claude to check a new monitoring host. A site-reliability engineer tries to add the rule with the same script that configures the company's other Slack channels, but this time the target is the Bundle that their on-call setup attached.

A Claude Tag Bundle holds domain entries, which allow or block Claude's network requests to the hosts they name. The Claude Tag API (beta, Claude Enterprise organizations only, beta header `experimental-claude-tag-2026-10-21`) manages those entries, but it can't change every Bundle. Some Bundles change only in claude.ai, and the one that an on-call setup attaches is among them.

The engineer should make this change in claude.ai. The script should skip that Bundle when it writes, and it should allow for other such Bundles, because the on-call one is only one example.